**Telling a linking error from a billing error**

An error that shows up on an app's redirect URI, or comes back from the code exchange, means that the attempt to tie a customer's Claude organization to a user profile failed and created no connection. In the linked billing beta of Claude Platform OAuth, these are linking errors. They differ from billing errors, which come from the Claude API. The service that issues linking errors is `auth.claude.com`.